The `pptx-author` skill belongs to the market-researcher agent plugin in Anthropic's financial-services GitHub repository, at `plugins/agent-plugins/market-researcher/skills/pptx-author/SKILL.md`. It produces a `.pptx` file on disk instead of driving a live PowerPoint document. The skill is meant for headless runs, meaning managed-agent (CMA mode) sessions in which no Office app is open. In those sessions the PowerPoint deck has to be delivered as a file artifact.